`build_report.py` is the script that refreshes the report in the Code Modernization plugin for Claude Code. The plugin's `/code-modernization:modernize-verify` command tells Claude to run it at the very end, after the verdicts are written, and then to name the user's next step:

```
python3 "${CLAUDE_PLUGIN_ROOT}/scripts/build_report.py" $system
```

Here `$system` is the name of the legacy system being verified. The command treats the report as a convenience only. If the script fails, or if `python3` is missing, Claude is told to say so in one line and carry on.